# Design note: requiring Claude Code sign-in on a Windows fleet

**Scope.** Our Claude Code settings live in the Enterprise Admin Console, and sign-in from Claude Code is on. This note covers Windows computers that don't run Claude Desktop on our provider, because `enforceAnthropicSignIn` and `requiredMinimumVersion` must stay off computers that do. We removed our earlier managed settings and will deploy one small file with `forceLoginOrgUUID`, `enforceAnthropicSignIn`, and `requiredMinimumVersion`.

**Side effect on retention.** Placing managed settings on a computer makes Claude Code stop reading `HKCU`. The retention period that we set there therefore moves into the new file under the key `cleanupPeriodDays`.

**Preparation by developers.** Developers remove their Anthropic API keys before the file arrives, since Claude Code won't start a session that has one once `forceLoginOrgUUID` is deployed. A few computers use `allowedAdminConsoleOrgUUIDs`. They retain that setting, and it stands in for `forceLoginOrgUUID`.

**Acceptance test 1: the requirement holds.** A developer who has never signed in, or who has run `claude auth logout`, runs `claude`. The expected result is this message, followed by an exit:

```text
This computer's managed settings require a sign-in to Anthropic
```

Should Claude Code start anyway, we check that its version is 2.1.336 or later and that the file is readable by developers' accounts.

**Acceptance test 2: the console settings apply.** A signed-in developer starts `claude` and runs `/status`. The **Setting sources** row has to include `Enterprise managed settings (remote)`. That label is how Claude Code refers to the settings from our console.